**The order of steps when adding OneSignal with Claude Code**

Installing the SDK comes first, working through credentials comes second, and confirming that a message was delivered comes last. Each of these stages of OneSignal onboarding has its own skill, which makes three in total, run in sequence: `setup`, then `credentials`, then `verify`. All three ship together in the OneSignal plugin for Claude Code.